**`order_by` and `order` on List Review Cases**

`order_by` picks the sort field for the Claude API's beta List Review Cases endpoint, `GET /v1/compliance/review/cases`. It accepts `created_at`, the default, which is when Anthropic sent the compliance review case, or `updated_at`, which is when the case last changed. `order` sets the direction: `desc` gives newest first and is the default, while `asc` gives oldest first. Results are sorted by the chosen field and then by `id`.

```
GET /v1/compliance/review/cases?order_by=created_at&order=asc
```